**Static secrets that Anthropic stores and passes to the proxy**

A password, bearer token, or AWS secret access key can reach a self-hosted Agent Proxy from Anthropic at the time a Claude Code session's request calls for it. This happens with static secrets saved at the organization level, which Anthropic keeps in storage, unlike secrets the proxy reads through its own secrets file. They are the credentials in a Claude Tag bundle, saved under Organization settings > Claude Tag at https://claude.ai/admin-settings/claude-tag.